The Claude for Manufacturing plugin marks four of its five commercial values as sensitive. Labor rate, burden rate and margin rules are sensitive in their own right. Downtime cost per hour is sensitive as well, because it is derived from those three and inherits their handling. The fifth value, scrap costing basis, is not marked sensitive: the plugin describes it as internal-only but not confidential in the same way.